# Troubleshooting: `/auto-mode-setup` won't run in Claude Code

`/auto-mode-setup` is the Claude Code command that drafts `autoMode.environment` entries, the descriptions of trusted infrastructure used by the auto mode classifier. It can fail to start with either of two messages, and they have different fixes.

## `Unknown command: /auto-mode-setup`

**Did you just install or upgrade?** The command can be missing from the first session after an install or upgrade. Start a new session and try again. Some setups also start later sessions without it, so continue down this list if it is still absent.

**Is your version too old?** Run this in your shell:

```bash
claude --version
```

The command is offered on Pro, Max, Ultra, Team, and Enterprise plans and with a Claude Console API key, but the minimum version differs. Pro, Max, Ultra, and Team users need v2.1.228 or later, and on native Windows those plans need v2.1.233 or later. Enterprise users and anyone on a Claude Console API key need v2.1.283 or later. Update Claude Code if you are below your minimum.

**Is feature-flag fetching off?** Before v2.1.304, sessions with telemetry turned off, sessions on a third-party provider, and Claude apps gateway sessions don't get the command when feature-flag fetching is off in them. Updating to v2.1.304 or later resolves this case.

## `/auto-mode-setup isn't available in this environment.`

This message comes from a cloud session. Open an interactive Claude Code session in your terminal and run the command there.

## Confirming the fix

Once the command runs and you accept its draft, the entries land in `~/.claude/settings.json`. Run `claude auto-mode config` to see them.